**Ran `/plugin install <plugin>@claude-plugins-official` in Claude Code. Got `Marketplace "claude-plugins-official" not found`. Fix?**

Your machine doesn't have the official marketplace registered yet, so Claude Code has no catalog by that name to install the plugin from. Register it yourself from inside a Claude Code session:

```text
/plugin marketplace add anthropics/claude-plugins-official
```

Once that succeeds, `/plugin marketplace list` includes the official marketplace. Then run the original `/plugin install <plugin>@claude-plugins-official` line again. The add command takes the GitHub form `anthropics/claude-plugins-official`, while the install command uses the short name `claude-plugins-official` after the `@`.